**Write tools on a work or school account: what admins must do**

Write tools are the part of Claude's Microsoft 365 connector that take actions, such as sending email, managing calendar events, creating files and posting Teams messages. On a work or school account they need two pieces of admin setup. A Microsoft Entra administrator has to consent to the updated permissions, and the organization has to enable write tools for your account. Anyone who connected before write tools launched, or before the Teams write tools launched, should ask their admin to finish both steps.